The optional `budget` on a scheduled deployment (Claude Managed Agents, beta header `managed-agents-2026-04-01`) is copied onto each session that the deployment starts. It therefore bounds every run on its own and is not a cumulative ceiling across runs. Amounts are expressed in cents: a cap of `"2000"` allows up to about $20 USD on the first run, up to about $20 again on the second, and so on for each later run.